**Q: We run Claude Managed Agents sandboxes on GKE. Since we never touch the Agent Sandbox add-on, can we ignore it during cluster upgrades?**

You can't, because Google upgrades the Agent Sandbox add-on together with the cluster. A cluster upgrade can therefore bring a new version of the controller that creates your sandbox pods.

Run `preflight` after every cluster upgrade. It reads the template as the cluster stores it and dry-run-creates a sandbox, so a changed schema or a changed admission policy fails a check. It is also worth confirming the target version ahead of time: the `cma-sandboxes` Helm chart, which installs the sandboxes, works with the add-on of GKE 1.35, 1.36 and 1.37.